**Questions and answers: POST and DELETE calls for spend limits, groups and tunnels in the Claude API beta**

*How is a spend limit created or removed?*
`POST /v1/organizations/spend_limits` sets one, and `DELETE /v1/organizations/spend_limits/{spend_limit_id}` deletes one. Sending GET to those same two paths lists the organization's limits and retrieves a single limit.

*What happens to a spend limit increase request?*
While it is pending, it can be approved or denied by a POST to `/approve` or `/deny` under `/v1/organizations/spend_limit_increase_requests/{spend_limit_increase_request_id}`. A GET on that path retrieves the request, and `GET /v1/organizations/spend_limit_increase_requests` lists requests starting from the most recent.

*Can a group be created through the API?*
Yes. `POST /v1/organizations/rbac_groups` creates an RBAC (role-based access control) Group in the Claude Enterprise tenant. A group made this way has source type `"direct"`, whereas groups provisioned by an identity provider have source type `"scim"`.

*What is the status of the tunnel actions?*
The three POST actions under `/v1/organizations/tunnels/{tunnel_id}`, namely `/archive`, `/reveal_token` and `/rotate_token`, are Deprecated. So are the two reads, `GET /v1/organizations/tunnels` and `GET /v1/organizations/tunnels/{tunnel_id}`.

*Do tunnel certificates have the same status?*
They do. Creating a certificate with a POST to `/v1/organizations/tunnels/{tunnel_id}/certificates` is Deprecated, as is archiving one with a POST to `/v1/organizations/tunnels/{tunnel_id}/certificates/{certificate_id}/archive`. The GET calls that list certificates and fetch one by `certificate_id` carry the Deprecated label too.